An engineering manager who compiles a monthly tooling digest for her department heard that Claude Code was gaining a way to respond when something happens in a connected system. She needed the date and the status before writing it up.

The announcement is the Claude changelog entry of December 15, 2026, titled "MCP events are now in beta in Claude Code." MCP stands for Model Context Protocol, and the events come from MCP servers. Anthropic framed the release as a test: "We’re testing a way for Claude Code to react to events from MCP servers, and we’d like your feedback."

Her digest should therefore list the feature as a beta dated December 15, 2026. The entry labels it Beta and describes it as opt-in, available on the Pro, Max and Ultra plans.